`usage.speed` and the Usage and Cost Analytics API answer fast mode questions at different scales. The first is a field in one Claude API response, and its value, `"fast"` or `"standard"`, describes only that request. The second covers a whole organization, tracking how much fast mode (`speed: "fast"`, billed at premium prices) is used and what it costs.